**`com.anthropic.sdk.csharp*` and the OpenTelemetry settings of the Anthropic C# SDK**

`com.anthropic.sdk.csharp*` is the source that an app adds to its OpenTelemetry tracer provider in order to receive spans (trace records) from the Anthropic C# SDK. Native OpenTelemetry tracing arrived in version 12.56.0 (2026-10-14). Two settings switch it off. One is a property given when the client is initialized:

```csharp
OpenTelemetry = false
```

The other is an environment variable:

```
ANTHROPIC_OPEN_TELEMETRY=false
```